An IT administrator at an architecture practice is about to switch on automatic checking of the skills that staff add to Claude Desktop. She has heard that the check rewrites characters, and she worries that it will rename files, alter diagrams, or rewrite dozens of skills that designers saved last year.

In Claude Desktop on third-party (3P), the character changes made by skill scanning, such as converting Windows line endings, have limits. File names stay as they are. Files that the scan skips, for example PNG and JPEG images and PDFs, aren't altered either. A skill or plugin saved before she turned scanning on keeps its contents until the user saves it again. At that save it is scanned, and a **Pass** or **Caution** result brings the changes to its text files. Last year's skills are safe from rewriting until someone saves them.